Running desktop automation on Claude Opus 4.5, Claude Sonnet 4.6, Claude Opus 4.6, or Claude Opus 4.7 rules out the `computer_toolset_20260801` toolset, because these models have a single supported route to the computer use tool. That route requires a beta header; `computer-use-2025-01-24` and `computer-use-2025-11-24` are the two headers for earlier tool versions. The tool version to declare for these four models is `computer_20251124`.